**No error, but no upgrade either**

A project can keep installing `anthropic` without any failure and still never receive version 1.x of the Python SDK. That happens when the interpreter is 3.9: `pip` quietly settles on the last 0.x release, and nothing breaks in the meantime. Signs of the old floor include a `python:3.9` base image, tox/nox envs, a CI matrix row for `3.9`, trove classifiers and `requires-python = ">=3.9"`. What blocks the upgrade is the 1.x requirement of Python 3.10+.